**Q: Automatic mode selection is fine, but I'd like more control over a PR review job in Claude Code Action. Is there a way to tune it?**

Use the `claude_args` input, which Claude Code Action offers as advanced mode control for fine-tuning behavior in specialized use cases. The documented example combines a review prompt with two arguments, each on its own line:

```yaml
- uses: anthropics/claude-code-action@v1
  with:
    prompt: "Review this PR"
    claude_args: |
      --max-turns 20
      --system-prompt "You are a code review specialist"
    anthropic_api_key: ${{ secrets.ANTHROPIC_API_KEY }}
```

Because `prompt` is present, this step runs in agent mode, the automation mode. The example belongs to the action's experimental features documentation, which describes experimental features as unstable and unsupported for production use.